**Q: Manual loop, computer toolset, Python. Action 1 failed, so I skip actions 2 and 3. Do I just leave them out of the results?**

No. With the beta `computer_toolset_20260801` in the Anthropic Python SDK, a skipped computer `tool_use` still needs a result. Don't call `desktop.tool_result(use)` on your driver for it. Append an error result, a `BetaToolResultBlockParam`, that you build by hand:

```py
from anthropic.types.beta import BetaToolResultBlockParam

results: list[BetaToolResultBlockParam] = []
for use in uses:  # the turn's computer tool_use blocks
    if results and results[-1].get("is_error"):
        results.append({
            "type": "tool_result", "tool_use_id": use.id, "toolset_name": use.toolset_name, "is_error": True,
            "content": "Not executed: an earlier computer action in this turn failed.",
        })
    else:
        results.append(desktop.tool_result(use))
```

Because the placeholder is itself marked `is_error`, every later action in the turn is skipped the same way.